**Letting Claude pick one tool or several**

Suppose a Claude API request offers a weather tool and a time tool, and the developer wants Claude free to use either one, or both within the same assistant turn. Two defaults already produce that freedom. Parallel tool use, the ability to make multiple calls per turn, is on so long as `disable_parallel_tool_use` has not been set. The other default is the `tool_choice` value `auto`, which the Anthropic Python SDK expresses as:

```python
tool_choice={"type": "auto"}
```